Figma Make's early users shared examples that Anthropic's case study on Figma recounts. One, a designer, pitched a VC (venture capital investor) on a startup idea after prototyping it over a weekend, and the fully functional demo impressed the investor. Another user made a long-shelved concept interactive with the Claude-powered tool, which finally got the company talking about it again.